**New to this. Once we answer a Safety Case it's closed and we can't add anything, so how would Anthropic ever ask us a follow-up question?**

You're right that a response closes the Safety Case and can't be extended afterward. Follow-ups in Enterprise Frontier Safeguards (beta) arrive separately. When Anthropic needs more information about your response, one of two things happens: it sends a Safety Notice, or your Anthropic account team gets in touch with you.

Safety Notices are something you can poll for. Plan to check for them after you respond, and don't assume that a closed Safety Case means no further questions can come.